**Telling eligibility list download failures apart**

An HTTP status alone does not separate the two 404 cases of the Claude API's beta Download Eligibility List endpoint, since a retired file and an unknown version ID both come back as 404. Error handling should also allow for the API's general HTTP errors, which this endpoint, available only to platforms Anthropic has approved, can return too. For the endpoint's own codes, such as `eligibility_list_file_retired` and `eligibility_list_not_found`, read the response body at `error.details.error_code`.